A product marketer has twelve rival names in an unsorted list and no clear idea how to arrange them on a slide.

Step 4, competitor mapping, of the competitive-analysis skill in Anthropic's anthropics/financial-services repository offers four lenses and says to group by whichever fits. By business model, rivals fall into platform, vertical or horizontal. By segment, they are enterprise, SMB or consumer. By posture, they are direct, adjacent or emerging. By origin, they are incumbent, disruptor or new entrant.

When the user hasn't chosen a lens, the skill suggests putting the choice to them with `ask_user_question`, the tool it uses to ask the user questions. It regards grouping as a taste call on which the user likely has an opinion. The marketer could be asked, and might pick posture to separate head-on rivals from adjacent and emerging ones.